Effort is a parameter that governs how many tokens Claude uses, balancing the thoroughness of a response against efficiency. It first appeared on November 24, 2025, in beta and for Claude Opus 4.5. Two things changed on February 5, 2026: the Claude API stopped requiring a beta header for effort, and support extended to Claude Opus 4.6.